# How to roll out Claude Code to a team on Google Cloud's Agent Platform

Google Cloud's Agent Platform, formerly Vertex AI, can serve Claude models to Claude Code through your Google Cloud project. When several people will share the deployment, fix the model versions before rollout.

**Why pin.** Aliases are short names such as `sonnet` and `opus`. Left unpinned, they point at Claude Code's built-in default for Agent Platform. That default can trail the newest release, and your project may not have it enabled yet. Claude Code copes with a missing default by dropping to an earlier or lower-tier model at startup, but only a pin lets you choose the moment your users change models.

**Step 1: pin each alias.** Assign specific Agent Platform model IDs to the `ANTHROPIC_DEFAULT_*_MODEL` environment variables. In Bash or Zsh:

```bash
export ANTHROPIC_DEFAULT_OPUS_MODEL='claude-opus-4-8'
export ANTHROPIC_DEFAULT_SONNET_MODEL='claude-sonnet-5'
export ANTHROPIC_DEFAULT_HAIKU_MODEL='claude-haiku-4-5@20251001'
```

**Step 2 (optional): tidy the picker.** Once the pins are in place, you can hide older versions from the `/model` picker.

**Step 3: confirm the result.** Start Claude Code and run `/status`, then read four lines:

| Line | Expected content |
| :- | :- |
| `API provider` | `Google Vertex AI` |
| `GCP project` | Your project ID |
| `Default region` | Your region |
| `Model` | The resolved model |

A missing provider line means the process never received the environment variables. Export them in the shell that launches `claude`, or place them in the `env` block of your Claude Code settings file.